**Q: Supervised exams and ID checks feel heavy for an AI credential. Why does Anthropic bother with them for Claude certifications?**

A: Anthropic's explanation is that Claude certifications are used to make decisions, so proctoring (taking the exam under supervision) and identity verification matter. It names two such decisions. Certified practitioner counts determine a firm's standing in the Claude Partner Network, and those counts are also relevant when companies vet who will work on their systems. In Anthropic's words, "A credential can only support those decisions if the assessment is rigorous and validates a person's applied skills."